All the servers behind an amateur soccer league's fixture assistant have moved to a new credential. The developer wants the previous one disabled and needs to write clear instructions for whoever can do it.

The credential is an MCP tunnel connect token in Claude Enterprise, and revoking it is a job for an Owner, meaning someone with the Owner or Primary Owner role. The developer's request can list these steps:

1. In claude.ai, open the tunnel's page from **Organization settings > Tunnels** (https://claude.ai/admin-settings/tunnels).
2. Find the old token by its partial **Token** value.
3. Open that token's three-dot menu and select **Revoke**.

The request should go out only after no install of the tunnel uses the old token, because an install disconnects when its token is revoked. Afterward, the developer deletes the old Secret in each cluster that received a new one.